Restricting an Enterprise Frontier Safeguards (EFS) bucket's IAM roles to Anthropic's calls for a single customer takes that customer's user profile ID, which begins with `uprof_`. This applies when a company offers Claude to its own customers, and either party may be the one running Terraform. Without the ID, calls for the entire organization are accepted, possibly on behalf of the company's other customers. Supply it on each apply unless your file has it written in; a repeat apply with neither halts with no changes. The variable is `user_profile_id`:

```bash
AWS_REGION=us-east-1 terraform apply -var "bucket_name=<bucket name>" \
  -var "organization_id=<organization id>" -var "region=us-east-1" \
  -var "user_profile_id=<user profile ID>"
```